Kenji, a data analyst, asks Claude Code to publish an interactive page of his results and would like it to use a script hosted on unpkg.com. He has made several such pages today and wants a quick way back to them.

Two changes in Claude Code 2.1.281 apply. First, the Artifact tool now lets Claude load scripts from unpkg.com in artifact pages, so the script Kenji has in mind can be pulled in from there. Second, the session's artifact links under the prompt were merged into one footer pill, displayed as `⧉ name` or `⧉ N`. The pill opens `/artifacts`, and that list now puts the current session's artifacts first, so the pages Kenji made in this session appear at the top.